**Q: My SSH target is on our Claude Desktop allowlist, but I reach it through a bastion with `ProxyJump`. Only the final host needs listing, right?**

Not since Claude Desktop v3.1623.0 (2026-10-20). That release changed the managed configuration key `sshHostAllowlist`, which is in beta, so that a session's jump hosts had to be on the list too. A jump host is the intermediate machine, like your bastion, that the connection passes through.

The requirement covered jump hosts set with `ProxyJump` and those set with a `ProxyCommand` written in this form:

```
ssh -W %h:%p host
```

Jump hosts were matched by `HostName`, so your administrator should add the bastion's `HostName` value to `sshHostAllowlist` alongside the final host.